Getting rid of a Claude Cowork task happens in two stages. It vanishes from the user's task history at once, and Anthropic's backend storage systems delete it within 30 days. To clear several tasks, a user selects them in the Tasks list and clicks the trash icon. For a single one, clicking "⋮" beside the task brings up the option named "Delete," which is available whenever the user wants it.